**Sorting a backlog: which tickets the Claude Tag API can close**

An operations team at a Claude Enterprise organization has seven tickets about Claude Tag, the product in which Claude takes part in Slack as a teammate. The Claude Tag API is in beta and available only to organizations on Claude Enterprise. Here is how the tickets sort.

| Ticket | Where it is handled |
|---|---|
| Connect the first Slack workspace | claude.ai |
| Turn Claude on only in approved channels | API |
| Audit Claude Tag settings | API |
| Put the configuration in version control | API |
| Manage Claude Tag with Terraform | API |
| Have a script give a channel its tools | API |
| Update the support team's Bundle | API |

The first ticket blocks the other six. Connecting a Slack workspace is among the tasks that remain in claude.ai, and the API requires Claude Tag to be set up with at least one workspace or Enterprise Grid beforehand.

The last two tickets involve a Claude Tag Bundle, a named set of access to the organization's tools. Giving a channel its tools means attaching a Bundle to it. The update ticket asks for a new GitHub repository, a different service credential, and one more blocked domain. All three are within reach, since the API changes a Bundle's GitHub repositories, service credentials, and allowed or blocked domains, along with its instructions and its loaded plugins.

Whichever client does the work, each request sends `experimental-claude-tag-2026-10-21` in the beta header. Choosing the SDK or the `ant` CLI spares the team from adding it.